**Q: I'm new to agent security and keep seeing the word "spotlighting." What does it mean?**

As Anthropic's "Zero Trust for AI agents" guide describes it, spotlighting is a technique that helps a large language model (LLM) distinguish system instructions from user input, with the user input treated as less trustworthy. It uses a known schema, meaning the expected input format that the organization established earlier as part of basic input validation. Spotlighting techniques clearly delimit untrusted content. The guide places spotlighting at Advanced, the highest of its three capability tiers (Foundation, Enterprise and Advanced), as one of several layers for sanitizing input to agents.